Even a one-line instruction gets wrapped twice on its way to a Claude Managed Agents (beta) session. The sentence becomes the `text` of a `{ type: "text", text: ... }` block, and that block becomes an element of an array. In TypeScript, for an existing `session`:

```typescript
await client.beta.sessions.events.send(session.id, {
  events: [
    {
      type: "user.message",
      content: [{ type: "text", text: "Review the auth module" }],
    },
  ],
});
```

The inner array of blocks is the `content` field of the `user.message` event.